**Do I have to test every cost optimization idea for our Claude API app, or can I skip some?**

Skip most of them. A lever doesn't earn an eval cycle in either of two cases: its savings ceiling (the most it could save) is only a small fraction of the bill, or the saving would not repay the runs and effort needed to validate it. Validation isn't free, since every run that exercises the model spends real API money.

Expect the majority of levers to miss the cut on any given workload. When you present your ranked shortlist, show the profile evidence behind each number and state where the list stops, so readers can see which ideas were left out.